Each memory tool request on the Claude API gets its answer in a `tool_result` block. After a Claude 4 or later model sends a `tool_use` block asking for a memory operation, the application runs the operation against its own storage and puts the outcome in `content`:

```json
{"type": "tool_result", "tool_use_id": "toolu_01C4D5E6F7G8H9I0J1K2L3M4", "content": "..."}
```

The value of `tool_use_id` is copied from the `id` field of the `tool_use` block being answered.